**Iterate Based on Results**

"Iterate Based on Results" is the part of plugin-dev's System Prompt Design Patterns guide (agent-development skill, anthropics/claude-plugins-official) that covers what to do once an agent has been tested. It gives the prompt author five steps in order:

1. Identify where it struggled
2. Add missing guidance to system prompt
3. Clarify ambiguous instructions
4. Add process steps for edge cases
5. Re-test